**What each project role can do to EFS bucket objects**

Viewer, Editor and Owner, held at the Google Cloud project level, all reach into a bucket used for Enterprise Frontier Safeguards (EFS, in beta) customer-owned storage.

* **Viewer** can download objects from every bucket in the project. That includes Transcripts and Safety Case files, which aren't sealed and can be read once downloaded.
* **Editor or Owner** can additionally change or delete objects.

Let one project serve several Anthropic organizations only if you accept this access.